If you want your Rust program's Claude API calls to rely on the TLS library of the system and not on rustls, Anthropic's Rust SDK (beta) has a setting for it. The change is made when you add the `anthropic` crate, through one of its Cargo features, the named options that a crate exposes. Ask for `native-tls`:

```bash
cargo add anthropic --features native-tls
```